# Default versus cost-optimized deployment in riv2025-long-horizon-coding-agent-demo

The infrastructure README of anthropics/riv2025-long-horizon-coding-agent-demo, an archived demo built for AWS re:Invent 2025, gave monthly cost estimates for two configurations of its AWS CDK stack. The figures are the README's own approximations.

| Resource | Default (2 vCPU, 8 GB) | Optimized (1 vCPU, 4 GB, Spot) |
|---|---|---|
| ECS compute | Fargate, ~$85 | Fargate Spot, ~$35 |
| EFS (50 GB) | ~$15 | ~$15 |
| CloudWatch Logs | ~$3 | ~$1 (3 days) |
| Secrets Manager | ~$0.40 | ~$0.40 |
| Backup | ~$2 | ~$2 |
| **Total** | **~$105** | **~$53** |

Only two rows differ: compute and logs. Storage, secret storage and backup cost the same in both estimates.

The left column matches the stack's default options. `cpu` defaults to `2048`, which is 2 vCPU because 1024 units equal 1 vCPU. `memory` defaults to `8192` MB, `useFargateSpot` to `false`, and `logRetentionDays` to `7`. The two remaining options default to `claude-code` (`projectName`) and `dev` (`environment`).

The right column matches the README's cost-optimized example, which overrides four options through the `-c` flag:

```bash
cdk deploy \
  -c useFargateSpot=true \
  -c cpu=1024 \
  -c memory=4096 \
  -c logRetentionDays=3
```

According to the README, Spot instances are 60% cheaper. The optimized estimate combines Spot with half the CPU units and half the memory of the default.

In the other direction, the README shows a production example with more resources, using `-c environment=prod -c cpu=4096 -c memory=16384`. Neither of the two estimates covers that larger size.